A developer is building an agent that investigates late deliveries. It looks up an order, queries the carrier, and then checks the warehouse log. What the carrier returns should change what the agent does next, so the developer wants Claude to be able to reconsider after every lookup and not only at the start.

On Claude Platform this is called interleaved thinking. Thinking lets Claude work through a problem before it answers, and when Claude uses tools it can also think after each tool result. For the delivery agent, a carrier response showing no scan can be weighed before the next step is chosen.

In the Messages API, the thinking comes back in thinking blocks. Those blocks are required when the app returns tool results, and they should be sent back unchanged, including the ones that contain no text.